A Claude Code slash command whose `@` reference does not pull in a file may have wrong `@` syntax, an invalid path, or no permission for the Read tool; absolute or project-relative paths are the forms to use. Inline bash that fails has its own suspects: Bash missing from the `allowed-tools` frontmatter field, a syntax error within the backticks, or absent permissions, and trying the command in a terminal beforehand is advised. The plugin-dev plugin's command-development skill gives both sets of checks under its troubleshooting heading.